Getting `eligibility_list.csv` onto disk takes two Claude API requests, one to learn the newest version's ID and one to fetch the file. That CSV is Anthropic's list for checking which customers are eligible for zero data retention (ZDR). You don't add the required beta, `platform-efs-attestation-2026-11-05`, yourself when using the SDK or CLI. In Python, both steps live under `client.beta.user_profiles.eligibility_lists`:

```python
client = anthropic.Anthropic()

page = client.beta.user_profiles.eligibility_lists.list(
    policy="efs_edc_20261119",
    limit=1,
)
for version in page.data:
    print(version.id)

# Pass the id printed above
file = client.beta.user_profiles.eligibility_lists.download(
    "elst_011CZkZEw1jJdr7oATSiWoB2"
)
file.write_to_file("eligibility_list.csv")
```